**What is the Computer Toolset Quickstart in anthropics/claude-quickstarts, and how does it let Claude operate a desktop?**

The Computer Toolset Quickstart lives in the `computer-toolset` folder of Anthropic's GitHub repository anthropics/claude-quickstarts. It is the minimal VNC example of Claude's computer toolset, identified as `computer_toolset_20260801`, and it comes in both Python and TypeScript. The work splits three ways. The developer declares one toolset entry in `tools`. The model then calls each desktop action, such as `screenshot`, `left_click` or `type`, as its own tool. Finally a driver, the code that carries out those calls, runs them on a desktop, which in this example is reached over VNC.